A PDF of more than 10 pages is not inlined into context when a user `@` mentions it in Claude Code 2.1.30; a lightweight reference is returned instead. To read particular pages of a PDF, that release of Anthropic's agentic coding tool lets a range such as `pages: "1-5"` be passed to the Read tool, using its newly added `pages` parameter.